Elena audits an open-source SSH library that her company depends on. She worries that an automated assistant might open a public issue about a flaw before she has decided how to handle it.

The attack-surface-analysis skill's early reachability audit, in the Claude Security plugin for Claude Code, tells Claude: "STOP before you publish or report anything." Vulnerability reports, public patches, and maintainer contact belong to the user, and Claude leaves the inventory and the findings for her.

If a likely vulnerability turns up mid-audit, the skill has Claude flag it immediately, treat the details as sensitive, and leave all reporting, coordinated disclosure included, to the user. The audit's rules also say never to reach out to the internet for any reason. Whether and how to contact the library's maintainers is Elena's decision.